**Briefing: the Illumina example in the Parameter Fixation Strategy**

*Context.* The Parameter Fixation Strategy is a reference file in the scientific-problem-selection skill of Anthropic's Bio-Research plugin. It guides scientists on which project-defining choices, called parameters, to fix. Phase 4 uses Illumina's next-generation sequencing as a historical case of constraints driving innovation.

*The account.* As the skill tells it, next-generation sequencing wasn't designed, and the field got Illumina's approach of many short reads. Short reads looked like a limitation at first. They were not what researchers would have "asked for," and they seemed inferior to long reads.

*What followed.* The skill credits the constraint with four kinds of innovation:
- computational methods, such as assembly algorithms;
- novel applications, including RNA-seq, ChIP-seq and ATAC-seq;
- unexpected uses, such as protein folding via sequencing;
- biochemical creativity to work within the constraints.

*The lesson the skill draws.* "Constraints don't limit creativity—they focus it." A scientist who feels stuck is told to fix one parameter and let resourcefulness emerge.

*How it fits the strategy.* The example supports the skill's core principle, "Fix one parameter; let the others float," which rests on the claims that too many fixed parameters produce brittleness, too few produce paralysis, and constraints engender creativity. It speaks most directly to the under-constrained scientist described in the skill's Goldilocks Test, someone with 0–1 very broad parameters who doesn't know where to begin, describes the project generically, avoids committing and has decision fatigue. The test's target is 1–2 well-chosen parameters, where the scientist can explain why the constraint matters, has alternatives should an approach fail, and finds the constraint energizing.